Can a session that iterates against a rubric run with zero data retention (ZDR)? In general it cannot. Such a session uses outcomes, the beta Claude Managed Agents feature where a grader evaluates the agent's artifact and hands feedback back for the next iteration, and that feature is marked as not eligible for ZDR. Exactly one case is carved out of the rule, and it is named precisely: self-hosted Managed Agents under Legacy ZDR.